# Questions about `/design-sync` and design systems from standalone Claude Design

`/design-sync` is the Claude Code command that publishes a React design system's components to claude.ai as a Design System artifact. These questions come up for repositories that previously synced to standalone Claude Design, which has closed.

**My design system isn't listed in claude.ai's Design systems settings, or it is tagged Standalone. What now?**
Ownership decides the next step. An owner checks whether and how the design system can be moved from standalone Claude Design, then returns to the settings to copy the artifact's link. Everyone else asks the owner for the link and, if the move hasn't happened, sends the owner the move guide.

**Can I skip the move and start fresh?**
Yes. Request a new Design System artifact when Claude asks where to sync. Be aware that you will have two artifacts for one design system if the old one has moved or is moved later.

**Can I roll back a sync to the moved artifact?**
No, its changes are permanent. Claude first shows the artifact's link and the files to be replaced or removed. Confirm if you don't need their current versions. If you need them or have any doubt, decline, open the link, and choose **Duplicate** from the title menu. Ask the owner to make the copy when **Duplicate** is unavailable. Afterward, rerun `/design-sync` and confirm.

**The run ended by saying it can't reach standalone projects. Why?**
That message signals a missing requirement, as does a statement that it can't publish or an offer only to build locally. The requirements cover version, telemetry and feature-flag settings, session type, organization settings, artifact access and size. Correct the missing one, open a new session, and run `/design-sync` there.